**Q: We have saved chats from Claude Sonnet 4.6 that users will resume on Claude Sonnet 5.6. Can I send just the recent messages, and does it matter which of our accounts makes the call?**

Send the whole conversation, and use the original account. When a conversation changes models, include the full history in the request. That step applies to Messages API migrations to Claude Sonnet 5.6 from every starting model.

The account matters in your case too. When migrating from Claude Sonnet 5, Sonnet 4.6, Sonnet 4.5, Sonnet 4, or Haiku 4.5, replay stored conversations through the account that produced them. If you run several accounts, route each saved Claude Sonnet 4.6 chat back through the one that created it.